**When a user presses Escape on an MCP elicitation prompt**

Pressing Escape, clicking outside the dialog or closing it gives neither a yes nor a no to a Model Context Protocol (MCP) server that asked for input. A browser that failed to load leaves the request in the same state: the user made no explicit choice. The client's reply in these cases usually contains no `content` field. For elicitation in the 2026-07-28 MCP specification, in form mode and in URL mode, this kind of dismissal is reported with the cancel action, `{"action": "cancel"}`.